**We pitch both technical leaders and sales leaders. Does keeping one consistent brand voice in Tribe AI's Brand Voice plugin mean both get copy that sounds identical?**

It doesn't. The brand-voice-enforcement skill in Tribe AI's Brand Voice plugin for Claude Cowork lists ignoring the audience as a common enforcement mistake. It notes that the same voice can sound very different to a CTO than to a VP of Sales. Voice, the brand's personality and values, stays fixed for both readers. The difference is handled by tone flexes, the skill's term for adjustments along three dimensions: formality, energy and technical depth. Claude is meant to set those dimensions for the reader while the brand's character holds steady.